A genealogy service's research agent is close to its spending limit just as it finds a promising parish record. An operator proposes lifting the limit for an hour and restoring it afterwards.

That plan fails in Claude Managed Agents (beta). UpdateSession can remove a session's `budget` with `null`, but removal is one-way, and the budget cannot be put back on that session:

```
POST /v1/sessions/{session_id}
anthropic-beta: managed-agents-2026-04-01

{"budget": null}
```

The better move is the other thing that the same call allows: changing the cap. It can go higher or lower, provided that the new value exceeds the list cost that the session has already consumed. The operator can raise it now and lower it later, as long as the lower figure still clears that consumed cost. Amounts are in cents, so "500" means $5. Both options apply only to a session that was created with a budget.